Before sharing the AWS account that holds an Enterprise Frontier Safeguards (EFS) bucket, consider who has broad S3 and KMS permissions or the ability to create IAM roles. Those people can delete files, end Anthropic's access, and view file metadata, review files and transcripts. To get a log of role-made deletes with the role and source identity attached, though not of removals by lifecycle expiry, enable CloudTrail data events on the bucket.